A newsroom's data desk built a dispatcher that starts a container for each agent analysis job, but the worker inside has no idea which job it should serve. The developer considered writing a custom config file for each launch.

In a Claude Managed Agents self-hosted environment, environment variables carry that information. The work poller yields a `work` item, and the orchestrator injects five variables into the new container. Four come from the item, and `ANTHROPIC_BASE_URL` is passed through from the orchestrator. In Python, where that variable is set on the host:

```python
env = {
    "ANTHROPIC_SESSION_ID": work.data.id,
    "ANTHROPIC_WORK_ID": work.id,
    "ANTHROPIC_ENVIRONMENT_ID": work.environment_id,
    "ANTHROPIC_BASE_URL": os.environ["ANTHROPIC_BASE_URL"],
    "ANTHROPIC_WORK_SECRET": work.secret,
}
```

The session ID lives under `work.data`, while `work.id` identifies the work item. The secret is the per-session credential for the worker. The SDK's `handle_item()` falls back to these variables for its IDs and secret.